**Q: I passed `--load-baseline` to the MCP Inspector, my server was clearly slower than the saved run, and the job still passed. I can't find the comparison in my output file either. What happened?**

**A:** On its own, `--load-baseline` only reports. To make it a gate, add `--load-max-regression` with a budget such as `10%`. A figure that is worse than the baseline by more than that budget then exits `10` with the code `load_regression`. If you also set absolute thresholds, such as `--load-max-p99`, those are judged first.

As for the missing output, the comparison prints on stderr after the summary, one line per figure. A plain `>` redirect of stdout won't capture it, and `--quiet` drops it.